A developer maintains a booking system for a chain of veterinary clinics, and it calls Claude from C# to draft appointment reminders. An automated bot proposes dependency upgrades, and she wants a rule: merge anything that leaves the first number of the version alone, and review the rest by hand.

That rule assumes strict Semantic Versioning (SemVer), under which breaking changes arrive only in major versions. The Anthropic C# SDK, published as the `Anthropic` NuGet package, generally follows SemVer 2.0.0 conventions, with a stated exception: certain backward-incompatible changes may be released as minor versions. Two kinds qualify. The first is a change to library internals that are technically public but not intended or documented for external use. The second is a change that isn't expected to affect the vast majority of users in practice.

Her rule should therefore have minor upgrades of `Anthropic` built and tested before the merge.